Priya, a data analyst at a logistics firm, tries to add a colleague's plugin in Claude Code and gets a refusal that mentions policy. She reinstalls twice and changes networks, with no effect.

Her organization deploys managed settings, the administrator-controlled configuration that can restrict Claude Code plugins. When a command runs into one of these restrictions, Claude Code refuses it with a policy message. The useful step is to work out which setting caused the refusal and take that name to the administrator:

* `blockedMarketplaces` or `strictKnownMarketplaces` restrict marketplaces, the catalogs plugins install from.
* `disableSideloadFlags` turns off flags such as `--plugin-dir` that load from arbitrary paths.
* `disableCommandPluginSources` stops plugins produced by a marketplace-declared command.

Priya copies the exact message, matches it to the setting, and asks her administrator for that specific change.